Feeding instructions at a pet boarding kennel are typed freely by owners and turned into JSON by Claude Opus 5.6. The Python service crashed twice in a month: once inside the SDK call, and once on the next line, reading a field from `None`.

The service uses `client.messages.parse()`, the helper that validates structured outputs against a schema. In the Python and TypeScript Claude SDKs it has two unhappy outcomes. It raises an error when the JSON is cut short, and `parsed_output` is null (`None` in Python) when the response's `content` is empty. A `schema_enforcement_failed` response on Claude Opus 5.6 or Claude Sonnet 5.6 can produce either one.

So the developer wraps the call in `try`/`except` and also guards the result:

```python
if response.stop_reason == "end_turn" and response.parsed_output is not None:
    save_feeding_plan(response.parsed_output)
```